A paralegal at a small wealth management firm is cataloguing the files in a public code repository and comes across a legal document whose purpose and owner she needs to record. The repository is anthropics/claude-for-financial-advisors on GitHub, and the file is CLA.md. Its title is "Individual Contributor License Agreement," version 2.2. It applies to the Claude for Financial Advisors project, which the agreement describes as owned and managed by Anthropic, PBC. Throughout the text, Anthropic, PBC is called the "Company" and Claude for Financial Advisors is called the "Project." The project itself is an Anthropic plugin that gives financial advisors ready-to-run workflows for Claude Cowork. Her catalogue entry can therefore read: CLA.md, Individual Contributor License Agreement v2.2, Claude for Financial Advisors, Anthropic, PBC.